Page counts are missing for about a third of the PDFs in a seed company's catalog tracker, which pulls growers' attachments from claude.ai chats. Opened in an editor, those "PDFs" turn out to be readable prose.

Nothing is corrupted. The Compliance API's file content endpoint, available to Claude Enterprise organizations, returns whatever claude.ai stored. Some documents attached to chats, including Word files, PowerPoint files and some PDFs, are stored as the text extracted from them. The endpoint serves that text under the original file name, and the original document cannot be obtained through the Compliance API.

The labels around the download don't settle the matter: the name, the `mime_type` field and the `Content-Type` header can all still name the uploaded format. The tracker should inspect the returned bytes to identify the format, count pages only for real PDFs, and index the rest as text.